A project that already uses Zod can describe a Claude tool's input with it, too. Take an order lookup: a `z.object()` schema lists the input, and a `run` function returns the result. The beta method `anthropic.beta.messages.toolRunner()` executes the tool and resolves to a final message whose `content` has the answer. In the Anthropic TypeScript SDK, the beta helper that packages schema, name, description and function is `betaZodTool`:

```typescript
import { betaZodTool } from "@anthropic-ai/sdk/helpers/beta/zod";
import { z } from "zod";

const anthropic = new Anthropic();

const orderTool = betaZodTool({
  name: "get_order_status",
  inputSchema: z.object({ orderId: z.string() }),
  description: "Get the status of an order",
  run: (input) => `Order ${input.orderId} has shipped`
});

const finalMessage = await anthropic.beta.messages.toolRunner({
  model: "claude-opus-5-6",
  max_tokens: 1000,
  messages: [{ role: "user", content: "Where is order A17?" }],
  tools: [orderTool]
});

console.log(finalMessage.content);
```